An analytics developer starts Claude's answer with a few XML tags, then sends Claude's reply alone to a parser. The parser rejects it, because the text begins with a quotation mark and has no opening `<report>` tag.

This follows from how prefilling works in the Claude API. Prefilling means writing the start of the `Assistant` turn. On models that support it, Claude continues from where the prefill ends and does not repeat it. Given this prefill:

```xml
<report>
    <summary>
        <metric name=
```

Claude's output in a sample sales report begins:

```xml
"total_revenue">$842,567.00</metric>
```

The complete document is therefore the prefill followed by Claude's output, and the developer should join the two before parsing.

Prefilling is not supported on Claude 4.6 and later models or on Claude Mythos Preview, where system prompt instructions, or structured outputs on models that support it, take its place.